Approved, conditional and never are the three kinds of entry, each stored with its attached conditions, in the use case registry kept by Anthropic's AI Governance plugin. Conservative, middle and aggressive are the three choices for risk posture. Which regulation is in scope (the EU AI Act, state AI laws, sector regulators) goes under regulatory footprint. All three are sections of the practice profile used by `ai-governance-legal` in the claude-for-legal repository.